Raúl, the only IT person at a design agency, has to put an agent bridge on a public host so that browser users can reach it. His first container will not start.

The `Dockerfile` in Anthropic's MCP server quickstart for Claude Managed Agents (`managed-agents/mcp-server-typescript`) targets Fly, Railway, Render and Cloud Run. Five values are set as secrets on the platform: `ANTHROPIC_API_KEY`, `CLAUDE_ENVIRONMENT_ID`, `MANAGED_AGENTS_MCP_TOKEN`, `ALLOWED_HOSTS` and `ALLOWED_AGENT_IDS`.

The image sets `HOST=0.0.0.0`, and the server will not start on a non-loopback host until `ALLOWED_HOSTS` names the public hostname. Raúl had left that secret out, so he adds the hostname. TLS should be terminated in front of the server. `ALLOWED_AGENT_IDS` matters before deploying, because with no allowlist a caller holding the bearer token can reach every agent and every session in the workspace.